**Keeping a deployment's keys current**

Five minutes is the longest that an authorization server holds a fetched copy of a self-hosted Claude Managed Agents deployment's keys. If the administrator pasted the keys in, every new set replaces the old one immediately and in full, and a registered client gets the same update. These keys verify workload authorization grants, the JWTs traded for access tokens. The operator supplies the deployment's issuer URL along with the key set found at its `jwks_uri`.